Dele leads a customer support team and has been forwarding messages from the team's common address to his own inbox so that Claude can see them. With a work or school account, he can stop. Claude's Microsoft 365 connector can search a shared mailbox, or another person's mailbox, as long as he has delegate access to it in Microsoft 365. He has to name the mailbox by giving its email address in the request, for example: "Search support@example.com for messages about the renewal." How far the search reaches depends on his access. If it covers the inbox and not the whole mailbox, Claude searches the inbox. A personal Microsoft account doesn't include shared mailboxes, so this applies only to work or school accounts.